**If I import my local MCP servers on a new device, do the tools I blocked stay blocked?**

No. Tool permissions aren't imported into Claude Desktop on third-party (3P), so any blocks that you set on tools on the old device don't apply on the new one.

When you import an export file and confirm that it's yours, a second dialog lists up to five local MCP servers for that import, showing their full commands and environment variables. Read those commands before adding anything, because Claude Desktop tries to start the servers that you add right away.